Cache reads in Claude prompt caching fall into three price tiers, each measured against the model's base input price. The lowest tier, 2.5%, covers Claude Fable 5.2, Claude Mythos 5.2, Claude Fable 5.1 and Claude Mythos 5.1. The middle tier, 5%, covers Claude Opus 5.6, Claude Opus 5.5, Claude Sonnet 5.6 and Claude Sonnet 5.5. Models outside those two groups pay 10%, as Claude Haiku 4.5 does with its $0.10 / MTok read price on $1 / MTok input.